# Decision guide: when should Claude ask first?

Claude Desktop v20.3155.1 (2026-12-24) changed several approval prompts for third-party (3P) deployments. Find the case that matches your goal.

**You want people to be able to run tasks without prompts.** Set `skipApprovalsEnabled` to `true`; it is off by default. People can then choose "Skip all approvals" for tasks, and Claude uses tools, edits files, and fetches web pages without asking. This can put organizational data at risk. Tools that you blocked stay blocked, and tools that you set to `ask` still ask.

**You want a prompt before a connector reads data.** In this release, the read-only tools of Microsoft 365 and some other known connectors, such as Slack and Linear, began to run without asking in chats and tasks. For one tool, set it to `ask` in `toolPolicy`. For all of them, use `mcpPersistentAlwaysAllowEnabled: false`, and accept that it ends saved approvals as well.

**You wonder about decks and designs in local Code sessions.** Where `artifactsEnabled` is on with `artifactsDesignEnabled`, `artifactsSlidesEnabled`, or both, `/design` and `/slides` became available. Claude asks before saving one, and doesn't ask again for small changes to one that it saved in that session.

**You care about broad deletes on Windows.** In the Code tab's Auto mode, Claude used to refuse Git Bash deletes that don't spell out what they remove, such as:

```bash
cd out && rm -rf *
```

From v20.3155.1, Auto mode's safety check decides on them. Claude keeps refusing them where a deny or ask rule covers files or Bash commands.